**I registered our bucket for Enterprise Frontier Safeguards and it sits at `pending_configuration`. Did registration fail?**

No, the bucket is registered. `pending_configuration` is the Admin API status for an External Storage (Anthropic's record of your customer-owned bucket) that is registered but not yet activated. The Claude Console shows the same state as **Needs setup** under **Storage destinations**.

After the bucket is activated, and while no workspace uses it, the status is `available`, which the Console labels **Ready**.

| API status | Console status | Meaning |
| --- | --- | --- |
| `pending_configuration` | Needs setup | Registered, not yet activated |
| `available` | Ready | Activated, used by no workspace |

Enterprise Frontier Safeguards is in beta.